**Worked example: tearing down a GKE install while keeping the database**

A team runs self-hosted Claude Managed Agents on Google Kubernetes Engine (GKE). Its PostgreSQL database sits outside the cluster's `cma` and `cma-server` namespaces, Argo CD manages the deployment, and the storage class uses the `Retain` reclaim policy. The team wants to uninstall the stack and use the database again later.

*What survives?* The database does, since uninstalling touches only the two namespaces. Had it run inside one of them, it would be deleted along with the Secrets and the sessions' `/workspace` volumes.

*What must be saved?* The credentials live in Secrets that are about to be deleted. From `cma-server-db` and `cma-server-keys`, the team copies the database password, the encryption key, and the earlier keys in `CMA_STORE__CREDENTIALS_ENCRYPTION_KEYS_RETIRING`. Its server values file doesn't have `earlierNames: true`, so those Secret names apply. The team also copies files out of the sessions it cares about, because even the oldest session loses its files.

*What order?* The team permanently switches off Argo CD's automated sync. Sandboxes go next, ahead of the charts: the ones that the dispatcher made for sessions would not be stopped by `helm uninstall`, and they would lose network access. The last command below is the extra one for GKE.

```bash
kubectl -n cma scale deployment/cma-dispatcher --replicas=0
kubectl -n cma delete sandboxwarmpools --all
kubectl -n cma delete sandboxclaims --all
kubectl -n cma delete sandboxes --all
```

The team repeats `kubectl -n cma get sandboxes,pods,pvc` until no sandbox, sandbox pod, or volume is listed. Its `cma-egress` pods are still there, as expected. Then it finishes:

```bash
helm uninstall cma --namespace cma
helm uninstall cma-server --namespace cma-server
kubectl delete namespace cma cma-server
```

Because of `Retain`, the disks behind the volumes still exist, and the team deletes them separately.